Anthropic's Zero Trust for AI agents guide argues that detecting anomalies matters only if the response is quick enough to contain damage. Manual response, it says, creates delays during which compromised agents continue operating. Automated response limits exposure by taking immediate action, and the guide describes that action as ranging from terminating sessions to revoking credentials at machine speed.